**Worked example: a cost review in Claude Enterprise**

Suppose a finance team and a Claude Enterprise admin review what their organization spends on Claude, using the features that Anthropic described on July 2, 2026.

**Step 1: bring in the data.** The finance team already tracks its cloud bills in CloudZero. The Analytics API makes Claude usage and cost data available programmatically, so the team brings that data into the tool and views it alongside the rest of its cloud and AI spend. Datadog Cloud Cost Management is another tool that Anthropic names for this purpose.

**Step 2: narrow it down.** Results from the Analytics API can be filtered by date range, team, product or model. The team picks a date range and then looks at cost by model.

**Step 3: look at skills, plugins and artifacts.** Skills report their own usage and cost through the API. Endpoints that were new with the announcement track plugin adoption and artifact creation.

**Step 4: weigh cost against value.** For Claude Code, the admin opens the value tab in the admin console, which estimates productivity lift, cost per commit and annual value from usage and cost data. All formulas are shown there and the inputs can be changed, so finance can check each calculation.

**Step 5: adjust models.** If routine work is starting on the most expensive model, the admin can change the model default, meaning the Claude model that new conversations start with across chat, Cowork and Claude Code. Through entitlements, the admin also controls which models are available to specific roles or across the entire organization.